**Why a conversation was replayed in a fresh thread**

Seeing a Claude API conversation restart in a new message thread can trace back to end-customer attribution. When the request to continue the original thread fails with `404`, the SDK's thread helper replays the conversation elsewhere. One cause of that `404` is a mismatch in `anthropic-user-profile-id`: the conversation moved to or from a customer's ID partway through, with either a different ID or none on the other side. This applies where a `passthrough` user profile ID is involved in the switch.